**Which window an approved spend limit applies to**

If an approval sent through the Claude API names no window, the new per-user spend limit is written for the same period that blocked the member. A member blocked on a daily limit, for example, gets a daily limit. To choose the window explicitly, the caller sends `"daily"`, `"weekly"` or `"monthly"` in the request body, and null is accepted too. The optional parameter that takes these values is `period`, on the Approve Spend Limit Increase Request endpoint.

```json
{
  "amount": "50000",
  "period": "monthly"
}
```